Before writing code that manages a Bundle's credentials in Claude Tag, a developer has two things to confirm. The first is eligibility, because only Claude Enterprise organizations have access. The second is the release stage: this interface is still in beta and has a beta header value of its own. The interface is the Claude Tag API, and that value is `experimental-claude-tag-2026-10-21`.